Grace, a backend developer, has a quick question about naming files in a Claude Code plugin. She worries that getting help will pull thousands of words of documentation into her session.

The plugin-structure skill, in the plugin-dev toolkit of anthropics/claude-plugins-official, manages context through progressive disclosure: the material is split into layers, and the deeper layers come in only when required. There are three:

1. SKILL.md, about 1,600 words of core concepts and workflows
2. references, about 6,000 words of detailed field references and patterns
3. examples, about 8,000 words of complete working examples

The skill's README says that Claude loads the references and examples only as needed based on the task. File naming conventions, Grace's topic, are among the subjects covered in SKILL.md, the smallest of the three layers.